**Decision guide: who should be able to text your Claude Code assistant?**

The `/imessage:configure` skill in the iMessage plugin for Claude Code (`imessage@claude-plugins-official`) tells Claude to read the allowlist, the set of permitted senders, say who is in it, and ask: "Besides yourself, who should be able to text you through this?" Each answer, and one existing state, leads to a different action.

**Nobody else.** Keep the default `allowlist` policy and leave the list empty. Texting yourself from any device signed into your Apple ID, called self-chat, always bypasses the access gate.

**A partner, a friend or a couple of people.** Stay on `allowlist` and add each person by handle with `/imessage:access allow <handle>`. A handle is a phone number shaped like `+15551234567` or an email address shaped like `someone@icloud.com`; both are sample values.

```
/imessage:access allow +15551234567
```

**The policy is already `pairing`.** Under this policy, a code is auto-replied to every contact who texts the Mac. The skill instructs Claude to raise this immediately, without waiting to be asked, and to offer the command that switches back:

```
/imessage:access policy allowlist
```

**You ask for `pairing`.** Claude is told to push back and explain that every contact who texts the Mac would get an auto-reply. The skill accepts `pairing` only when the user insists and confirms that this is a dedicated line with few contacts, and even then it treats the choice as a one-off rather than a recommendation.